**Null summary and an async job in flight: should I summarize it myself?**

*Compaction on my Claude message thread produced nothing, and one async tool call hasn't finished. Writing my own summary seems easiest.*

Hold off while that call is running. A thread created from your summary wouldn't include the call, so its later results would have nothing to answer. With threshold compaction (the beta `compact_20260112` edit), two options preserve the call when the `compaction` block's `content` is `null`: resend the same request, or send the entire conversation without `thread`. Let `stop_reason` guide the choice. If it is `"refusal"`, meaning safeguards blocked the summary, go with the full conversation and omit `thread`.